**Q: Is the region where Claude runs inference fixed for my whole workspace, or can a single request choose it?**

A single request can specify it. The Claude API's beta Messages API (`POST /v1/messages`) has an optional body parameter named `inference_geo`, which specifies the geographic region for inference processing. Its type is a string or `null`:

```json
{"inference_geo": "<region>"}
```

The workspace supplies the fallback value. When a request doesn't specify `inference_geo`, the workspace's `default_inference_geo` is used. You can therefore omit the parameter on requests where the workspace default is the region you want, and include it on requests that should name a region themselves.